**Planning read-only access to Klaviyo data**

Minimal scopes, cursor pagination, rate limits and current API revisions are the four things that one Claude plugin skill uses when working on authorized read-only access to Klaviyo data. It applies to designing such access as well as to reviewing it. Read-only API planning is among the areas that the Klaviyo Skills – Automations.app listing says its 12 skills cover, and the skill described here is `klaviyo-api-readonly`.